# Comparison: Settings That Clear and the One That Does Not

Clearing a setting on a Claude Tag Slack channel removes the channel's stored value so that the setting is inherited. In the `anthropic_beta_claude_tag_slack_channel` resource of the Anthropic Terraform provider (public beta), `enabled` and `guest_policy` can be cleared, while `reply_mode` cannot.

| Setting | Purpose | Values | Effect of null |
|---|---|---|---|
| `enabled` | Whether Claude is on | `true` or `false` | Clears it |
| `guest_policy` | What Claude does while a Slack guest is in the channel | `allow`, `channel_only`, `restrict` | Clears it |
| `reply_mode` | How Claude takes part in the channel | `automatic`, `mention_only`, `always_awake`, `thread` | Never clears it |

Omitting `enabled` from `settings`, or removing it, makes Terraform clear the stored value. That carries a risk for a channel that stores `false`: Claude is on when nothing sets `enabled`, so the clearing can turn it on. Writing `enabled = false` keeps Claude off. Leaving out `guest_policy` clears it as well, although the API can refuse to clear it, in which case the apply fails and changes nothing.

A stored `reply_mode` can be changed but never cleared, and it keeps its current value when `settings` leaves it out. Null sent to a channel with no stored mode changes nothing, and null sent to a channel with a stored mode is refused. Sending `automatic` is the way to get Claude's default behavior.

Reply mode also belongs to channels alone. A workspace update that sends a value for it is refused, and one that sends null changes nothing. The read-only `sources.reply_mode`, which reports where the mode comes from, names the channel when the channel stores one. With `include_inherited=true` and no stored mode, it is `default`.